A nonprofit's finance volunteer asks Claude Code for a pie chart of spending by program. He gets ranked bars instead, and the vertical axis reads 8,500 where he expected an abbreviation. He wonders whether his request was misread.

It wasn't. The dataviz skill bundled with Claude Code was updated in version 2.1.314 on October 30, 2026 to answer donut and pie chart requests with ranked bars, or with a segmented bar that prints its values. Either form can come back when he asks for a pie or a donut.

The axis labels follow a second update in that release. The skill advises printing y-axis tick labels in full under 10,000, and horizontal tick labels in full under a million where they fit. His 8,500 is under the y-axis threshold, so it appears written out.